A language teacher tested his worksheet-making skill on several kinds of tasks, from vocabulary lists to reading passages. He wants to know whether some kinds are always tougher and whether any result goes against what he assumed.

Step 3 of benchmark analysis in the skill-creator plugin's analyzer agent, called "Analyze Cross-Eval Patterns", looks across the evals, the separate tests in a benchmark, instead of at a single check. It asks three questions. Are certain eval types consistently harder or easier? Do some evals show high variance while others are stable? Are there surprising results that contradict expectations?

Findings are written as freeform notes that name the eval involved. One sample note reads "Eval 3 shows high variance (50% ± 40%) - run 2 had an unusual failure", which identifies both the unstable eval and the run behind it.